**Briefing: results that can mislead a portfolio review**

Several results that a connected system returns look more conclusive than they are. The portfolio-rebalance-review skill in Anthropic's Claude for Financial Advisors plugin names these and tells Claude how to read each.

**An empty connector list.** The `ListConnectors` tool can reply "No installed connectors found" in a session where several connectors are live and working. Some clients show a user-facing card and return no data at all. The skill therefore reads an empty result as unknown, never as "nothing is connected". The tool may explain a gap that Claude has found, but it cannot establish one.

**A household search that finds nothing.** When two platforms could both supply holdings and performance, Claude runs one household or entity search in one of them. A name that fails to resolve there is no reason to try the other platform. Whether the search yields a match, several candidates, nothing or an unreadable error, the next move is to ask the advisor which system is the household's book of record, the one the review will draw on, before any further call to either platform.

**A custodian's household total.** A custodian reports only on the accounts it holds, so its totals are partial for a household with accounts elsewhere. When a custodian is among the options in the book-of-record question, Claude describes what each system gives and recommends neither.

**Addepar buckets with lookthrough on.** Lookthrough breaks a fund into its underlying constituents, while an IPS (investment policy statement) names its allocation sleeves at the fund-commitment level. The resulting buckets are incompatible, and no warning appears. For drift analysis, Claude queries with lookthrough off, leaving decomposition to a separate risk review. It groups by `direct_owner`, because `account` is not a valid grouping key and errors.